**`stop_reason: "refusal"` and false positives on Claude Fable 5.1**

`stop_reason: "refusal"` is what a request returns when Claude Fable 5.1's safety classifiers block it. Some of these blocks are false positives, meaning a benign request was stopped. The classifiers on Claude Fable 5.1 produce fewer false positives than the ones on Claude Fable 5 did at that model's launch, but they have not eliminated them. Finding vulnerabilities in source code is a permitted task on Claude Fable 5.1.